**Choosing GKE networking for agent sandboxes**

A network engineer at a media company is deciding how to build a GKE Standard cluster. It will run self-hosted Claude Managed Agents sandboxes, and a colleague has mentioned that the team may later want to control outbound traffic by hostname.

Any GKE cluster that runs these sandboxes must enforce NetworkPolicy, and two options satisfy that: Dataplane V2, which Autopilot clusters already have, or Calico on a Standard cluster.

The colleague's remark narrows the choice. The Helm chart `cma-sandboxes`, which installs the sandboxes, has an optional hostname egress mode, and that mode needs Dataplane V2. Calico meets the basic NetworkPolicy requirement on a Standard cluster but does not qualify for hostname egress. The engineer picks Dataplane V2 so that the mode stays available. A team on Autopilot has no such decision to make.